**Claude Science Linux version under WSL**

The Linux command-line version of Claude Science can run on a Windows computer under Windows Subsystem for Linux (WSL 2, not WSL 1) with Ubuntu 24.04 or later. In the Ubuntu terminal, where it is already installed, start it:

```bash
claude-science serve --port 8765 --no-browser
```

Then open the printed link, which starts with `http://127.0.0.1:8765`, in a Windows browser. Projects created there stay in WSL, and the Windows app keeps its own. The Windows app doesn't need WSL. The standalone app has closed: access ended December 16, 2026 (January 8, 2027 for Enterprise).